**Failed calls in a two-toolset turn**

A failed call, in a request that includes both beta toolsets of Claude's Python or TypeScript SDK, causes skips within its own toolset only. The tool runner drops the remaining calls of that turn that target the same toolset. After a computer call fails, the turn's browser calls are left in place. Loops written by hand should mirror this: keep failure tracking per toolset for each turn, and reply to a skipped call using the skip text that belongs to its toolset, browser or computer.